A developer running a recipe-planning app notices that some chats show a blank bubble. The server logs contain no exceptions, the HTTP status is 200, and the error-handling branch never fired. Her code reads the first item of `content` from the Claude API response and sometimes finds nothing there.

This pattern points to a refusal, which is what the Claude API returns when Claude declines a request. A refusal is a successful 200 response, so nothing that watches for errors will catch it. The signal is in `stop_reason`, which is set to `refusal`. When the refusal arrives before Claude has produced any output, the `content` array is empty, which accounts for the blank bubble.

The fix is a matter of order: check whether `stop_reason` equals `refusal` first, and read `content` only after that check.